**Step 7 of trusting a deployment**

Step 7 closes the procedure by which an authorization server's administrator trusts a self-hosted Claude Managed Agents deployment for workload authorization grants, the JWTs it signs to get access tokens. In this step the administrator gives the deployment's operator the exact issuer URL, the token endpoint, the scope names, and any client ID. The administrator also says whether a service on those ports or on the MCP server's ports trusts the deployment's network. An admin API is one example of such a service.